**Only the tail end of a months-long chat, please**

*Chatty question: one claude.ai conversation has run since winter and I want just what happened after April 10. Can the Compliance API trim it for me?*

Yes. Get chat messages takes range bounds on either `created_at.*` or `updated_at.*`, using the operators `gt`, `gte`, `lt` and `lte`. A separate `order` parameter sets the direction to `asc` or `desc`. This request asks for messages created on or after that date, in descending order:

```bash
curl --fail-with-body -sS -G \
  "https://api.anthropic.com/v1/compliance/apps/chats/claude_chat_01H5CWunD7RpVJ5bHa8RCkja/messages" \
  -H "x-api-key: $ANTHROPIC_COMPLIANCE_ACCESS_KEY" \
  -H "anthropic-version: 2026-10-21" \
  --data-urlencode "created_at.gte=2026-04-10T00:00:00Z" \
  --data-urlencode "order=desc"
```

Add an `lt` or `lte` bound to close the window at the other end. The call requires a Claude Enterprise organization and a Compliance Access Key with `read:compliance_user_data`.